The "No Video" table in the Zoom plugin's Video SDK troubleshooting reference covers three issues in the Zoom Video SDK. A black screen may mean permission was denied, and the solution is to request camera permission. Video not starting may mean the camera is in use, so other apps using the camera should be closed. Poor quality may come from limited bandwidth, which calls for checking the network connection. The Zoom plugin is a partner-built Claude plugin for Zoom integrations.